An IT lead at a retail chain has made several connectors available in Claude and is curious how each one gets used from day to day. She would also like to break the figures down to see which products, groups or people account for the use.

The Claude platform's organization Analytics API provides `AnalyticsConnectorActivity`, an object holding per-connector activity data for a given day. The dimensions available for grouping that activity are defined by `AnalyticsConnectorGroupBy`:

```
AnalyticsConnectorGroupBy = "product" or "rbac_group_id" or "user_id"
```

To compare connector activity across products she picks `"product"`. For a view by group the value is `"rbac_group_id"`, and for a view by individual it is `"user_id"`. These are the three values the type lists, and they are the same three that `AnalyticsArtifactGroupBy` offers for artifact activity.